A nursing student had a question about the Claude account that came with her enrollment and posted it in a class group chat, where three people gave three different answers. Her account is a Claude for Education plan account, and Anthropic encourages users with any questions about such an account to contact their university's administrator or administrators. That contact makes sense because so much is settled at the university. Its designated Primary Owner manages the account and all associated data, its organization determines which Claude services and features she can access, and use of the account is governed by the agreement between Anthropic and the university. She should find out who administers Claude for Education on her campus and send the question there.